A tool that converts old blogs into static sites relied on two Claude Agent SDK conveniences in TypeScript: it showed an outline of the work before touching any files, and it stopped after a fixed number of rounds. Its developer is moving it to Claude Managed Agents (beta) and asks where those two behaviors go.

Anthropic runs the agent loop in Managed Agents, and the tradeoff is that a few things the SDK handled automatically become the client's responsibility.

Plan mode becomes two sessions. The first is a planning-only session that produces the outline. The second runs that plan. Each is created with `client.beta.sessions.create()`, and the client passes the plan along in a `user.message` event.

The SDK's `maxTurns` option (`max_turns` in Python) becomes a count kept client-side: the code that sends and receives session events tracks the number of turns itself.